"We never touch the cluster, so why would anything change?" says the founder of a translation marketplace whose glossary-checking agents run on Google Kubernetes Engine (GKE).

GKE changes it for them. Self-hosted Claude Managed Agents runs its sandbox pods, where workers execute the agent's shell and file tools, through the Agent Sandbox add-on on GKE. GKE's automatic upgrades replace that add-on's `v1alpha1` API with `v1beta1`, so the sandboxes need to move too.

Migration is required if the cluster still uses `v1alpha1`, or if any install of the sandbox chart does. Either condition is enough. The cluster check reads the stored versions of four custom resource definitions: `sandboxes`, `sandboxclaims`, `sandboxtemplates`, and `sandboxwarmpools`. The install check reads the API version of the `SandboxTemplate` object in each environment's Helm manifest. The stakes rise with the version: GKE 1.37.2-gke.1325000 or later removes `v1alpha1`, and without the move no sandbox starts.